A logistics team is choosing a Claude model to write notes about delayed shipments. Their manager asks for a rough sense of how quick each candidate is, and she doesn't want a breakdown of how many tokens go in or come out each second.

The measurement that answers her question is baseline latency. For the Claude API, baseline latency is the time the model takes to process the prompt and generate the response, without considering input and output tokens per second. It gives a general idea of the model's speed.

The team can report that figure as a broad indication of how fast each model is. It is a different measure from time to first token, which runs from the moment the prompt is sent until the model generates the first token of its response.